**Q: Isn't a Claude skill just a long block of written instructions?**

Instructions are only one part. A Claude skill bundles three types of content: instructions, reference materials, and scripts. The instructions live in SKILL.md, reference materials and assets are files Claude consults or uses in output, and scripts are executable code Claude can run. An example skill folder looks like this:

```
my-skill-name/
  SKILL.md
  scripts/
  references/
  assets/
```

Knowing these three components helps you articulate what you need when you create a skill with Claude through conversation.